Lena, a DevOps engineer at the StockPilot workshop, tells Claude she is finished and expects a commit command. She gets questions about her experience instead and wonders why.

The submit-solution skill in the GitHub repository anthropics/cwc-workshops tells Claude to ask three questions before touching git, either with AskUserQuestion or in plain conversation:

1. "Which subagent approach did you go with for cycle 3?"
2. "What was the hardest part of the workshop?" The skill's examples are a specific cycle, a concept, the tooling or the timing.
3. "One thing you'd change about it?"

Claude holds onto Lena's answers because they go into the body of the pull request (PR) it opens later. That PR description doubles as the workshop feedback form, so her replies are part of the submission.